A platform engineer runs his company's central logging pipeline. Staff have started using Claude inside Google Docs and Slides, and he wants those sessions to arrive in the same pipeline instead of asking people for screenshots.

Claude for Google Workspace (beta) supports OpenTelemetry audit export, listed among the Claude Enterprise security controls. It depends on one condition: a Claude admin must have configured a custom OpenTelemetry collector for Office agents in Organization settings. When that collector is in place, sessions from Google Docs, Sheets, and Slides send it the full audit trail, including prompts and tool inputs and outputs. The engineer's step is to ask a Claude admin whether the collector for Office agents is configured, and to have it set up there if it isn't.